Can an incoming HTTP request launch a Claude Managed Agents session through Anthropic's webhook feature? No. The traffic that Anthropic defines under that name goes outward, from Anthropic to a server you run, and its subject is a change in the state of a session or a vault. If the goal is to hear about such changes, Managed Agents webhooks fit. If the goal is to trigger a session, they are the wrong tool.